Extended thinking, written `thinking.type: "enabled"`, works on a limited group of models on the Claude API: Claude 4.6 and earlier models, and Claude Mythos Preview. It also conflicts with prompt cache pre-warming, in which a `max_tokens: 0` request writes the cache before real traffic. A request body with this pair returns `invalid_request_error`:

```json
{"max_tokens": 0, "thinking": {"type": "enabled"}}
```

A pre-warm is supposed to send the same thinking setting as the real requests, so extended-thinking traffic cannot be matched by one.